When an AI policy implies that a human oversees decisions but an AI Impact Assessment (AIA) shows an automated decision deployed, that mismatch gets flagged. So do three others found in AIAs: a newly added vendor outside the policy's coverage, approval conditions that the policy does not reflect, and a use case absent from the registry of approved, conditional and never use cases. Claude is instructed to raise these flags in the sweep mode of the ai-governance-legal plugin's policy-monitor skill (anthropics/claude-for-legal).